Inference hooks adds a step ahead of each response in Claude Enterprise products. Once the feature is on, Claude sends every prompt to a server that the organization hosts before generation starts. The server compares the prompt with the organization's policy and replies allow or deny, and Claude waits for the reply before it continues. When the server is unreachable, returns an error, or doesn't answer in time, the "Failure handling" setting takes over, and its default lets the request go ahead without a check.